**One retry for an access-denied provisioning failure**

Having every signed-in user quit through **☰ > File > Exit** and then immediately rerunning the provisioning fixes one kind of failure when deploying the Claude Desktop on third-party (3P) offline package on Windows. A repeat failure, or any other error, goes to the Anthropic representative, with no restart and no sign-outs. The retry is meant for the access-denied case, recognized by error `0x80070005` ("Access is denied") from `Add-AppxProvisionedPackage`, or by the Intune script `Install-Claude.ps1` exiting with code 1 after printing "ERROR: Access is denied."